**`authentication_error` from a federation token exchange**

`authentication_error` with HTTP status `401` and the message `Authentication failed` is a response that the Claude API can return when a Workload Identity Federation (WIF) token exchange fails. The response is opaque, so it does not explain why the exchange was denied. The deny reason appears in the Claude Console on the authentication history page, at `https://platform.claude.com/keys/workload-identity?tab=history`.